Entries in `predefined_agents` come in three forms in Claude Managed Agents (beta): a string agent ID, an object `{type: "agent", id, version?}` whose version is optional, or `{type: "self"}`. The list is optional, holds up to 20 entries, and is available on enabled `workflows` and on enabled `subagents` in a `multiagent_20261001` config.

```json
{
  "type": "multiagent_20261001",
  "workflows": {
    "type": "enabled",
    "predefined_agents": [
      { "type": "self" },
      { "type": "agent", "id": "agent_def456" },
      "agent_abc123"
    ]
  }
}
```